**Q: My understanding is that pulling a full, unfiltered aging report from QuickBooks breaks even for an ordinary business, not only a huge one. Is that right?**

Yes, according to the data sources reference of the report-builder skill in Anthropic's small-business plugin. It says that an unconstrained aging call, one with no narrowing arguments, "fails on any real book." On a mid-size ledger, the accounts receivable (AR) aging summary returns well over a hundred thousand characters, overflows the tool output limit and comes back as nothing usable. The reference states that this is not an edge case and calls it the normal result for a business with a few hundred customers. For that reason, the skill tells Claude to constrain QuickBooks aging reports every time.